**Who can turn on the Compliance API on Claude Platform on AWS, and is the HIPAA setting on the same page?**

Both need the Admin role in the Claude Console, but they live in different places. You turn on the Compliance API from the **Compliance** page. Its **Compliance API** toggle goes through the AWS gateway, so it also needs an IAM action.

**HIPAA compliance** is a card on the Data retention page (`platform.claude.com/data-controls/retention`), for organizations with an active private offer. After you accept the offer, the card can take a day or more to appear. An organization with a Zero Data Retention (ZDR) arrangement needs a separate organization in another AWS account, with its own active private offer. Once enabled, HIPAA readiness is permanent, and an administrator can't disable it.